Letting a Claude agent search a body of documents takes two jobs: converting the text into vectors, called embeddings, and keeping those vectors in a vector database that can be queried. For storage and querying, the March 14, 2024 Claude Cookbook tutorial "Claude RAG agents with LangChain v1" relies on Pinecone, accessed with a free API key. For the conversion it calls Voyage AI's embedding models, which need a key of their own, through the Python LangChain class `VoyageEmbeddings`.